A city transit agency publishes one URL for its Model Context Protocol (MCP) server. Some rider apps use the older `initialize` handshake (legacy, revision `2025-11-25` and earlier), while newer ones send version and capabilities in each request's `_meta` (modern, revision `2026-07-28` and later). The operations engineer plans to stand up a second endpoint and ask app makers to choose the right one.

A second address is not required. A dual-era server, which supports both modern and legacy versions, MAY serve both eras concurrently on the same endpoint or process. It tells clients apart by how they open: requests with modern `_meta` are served statelessly, and an `initialize` request selects legacy semantics, scoped to the session on HTTP. The specification says MAY, so serving both eras concurrently is permitted but not mandatory.